**`DIRECT_API_OPEN` in `egress-check.sh`**

`DIRECT_API_OPEN` chooses how the egress check script for the self-hosted Agent Proxy (public beta) tests the Anthropic API from a self-hosted Claude Code runner. Set it to `yes` only if you opened direct API access for the runners. The script then requests `https://api.anthropic.com/v1/models` at `API_IP`, the API's address, and passes on a 401:

```bash
code=$(curl -s --noproxy '*' -m 10 -o /dev/null -w '%{http_code}' \
  --resolve "api.anthropic.com:443:$API_IP" https://api.anthropic.com/v1/models)
```

With `no`, it passes only when `API_IP` on port 443 is blocked.